**My flight backend accepts a destination, a date, and up to ten passengers, and it rejects anything extra. How do I express that for Claude in Python?**

Use strict tool use, which fits cases where parameters must exactly match a schema. Put `"strict": True` on the tool definition that you pass in `tools` to `client.messages.create` in the Python SDK:

```python
tools = [
    {
        "name": "search_flights",
        "strict": True,
        "input_schema": {
            "type": "object",
            "properties": {
                "destination": {"type": "string"},
                "departure_date": {"type": "string", "format": "date"},
                "passengers": {
                    "type": "integer",
                    "enum": [1, 2, 3, 4, 5, 6, 7, 8, 9, 10],
                },
            },
            "required": ["destination", "departure_date"],
            "additionalProperties": False,
        },
    }
]
```

The `enum` limits `passengers` to the integers 1 through 10, and leaving it out of `required` keeps it optional. `"additionalProperties": False` shuts out extra fields. The `input` follows this schema when the stop reason is `tool_use`.